**Embedding schema text once, 128 items at a time**

New items passed to an already populated store are ignored in the Python vector store of the Claude Cookbook's "Text to SQL with Claude" guide, dated September 23, 2024, because loading is guarded by `if not self.embeddings:`. On an empty store, the `"text"` value of every item goes to VoyageAI in slices of 128, each item's `"metadata"` value is stored, and the result is saved. The method with this behavior is `load_data` on the `VectorDB` class, and its embedding call is the following one.

```python
self.client.embed(texts[batch : batch + 128], model="voyage-2").embeddings
```